**The Pigment plugin for Claude: an overview**

Pigment is a plugin listed in the Claude marketplace for people who keep business data and planning models in a Pigment workspace. With it, a user can analyze that data and build custom Pigment models, metrics and boards by describing the work in natural language. The marketplace listing sums up its purpose in one line: "Analyze business data and build planning models in your Pigment workspace."

The plugin appears under two marketplace categories, Data and Databases. Its developer tier is Verified. In the Claude marketplace, that label goes to plugins from developers whose identity Anthropic has verified.

The plugin comes with skills, each carrying a name and a description of when to use it. Those listed include:

- `aggregating-view-data`
- `analyzing-pigment-data`
- `architecting-multi-application-solutions`
- `auditing-a-pigment-application`
- `building-a-full-application`
- `building-pigment-frames`

The last name in this list uses a Pigment term that needs a definition. A Pigment Frame is a full-page visualisation that is custom-coded and reads Pigment data. Its code can be JavaScript, canvas or inline SVG. The `building-pigment-frames` skill applies at three points in a Frame's life: when the Frame is first built, when it is updated, and when something in it needs troubleshooting.